**Who can manage standing work in a Claude Tag channel**

Standing work is the scheduled activity Claude Tag (Claude in Slack) runs in a channel, such as routines that post a weekly digest. Anyone in the channel can list it, edit it, or disable it. This matters when you pause your own channel's scheduled posts before time away: a teammate in that channel can turn a paused routine back on early if the coverage needs it.